**Q: Meridian Connector for QuickBooks: one transaction at a time, or bulk too? Which kinds?**

Both single and bulk work are covered. Meridian Connector for QuickBooks is a plugin on the Claude marketplace that gives Claude read and write access to QuickBooks Online, and its listing says Claude can use it to create arbitrary QuickBooks transactions, with journal entries named specifically as one kind. For volume work, the listing gives two cases: bulk-creating invoices and importing credit card transactions. A bookkeeper with a long run of invoices to raise, or a set of card transactions to bring into the books, can hand that job to Claude through the connector.